**Does a code helper for our own engineers count as internal?**

Engineers at a regional electric utility use Claude to review pull requests and explain old scripts. Nobody outside the company touches the tool. While linking the utility's AWS account in Anthropic's Verification Portal, the platform developer is asked what the account is used for and has to pick a label.

**Internal use** fits. The portal's question, which can appear for AWS accounts and Google Cloud projects, gives that label to assistants, coding help, or data analysis for you or your team. Help with the team's own code falls squarely inside it. The other label, **Customer use**, is for a product or service used by people outside the business.

The developer selects **Internal use**, after checking that no outward-facing product shares the account, since changing the answer later requires Anthropic support.